**I read that 1.36.3-gke.1767000 was the "safe" GKE version for Agent Sandbox, and we're on a later 1.36 patch. Our self-hosted Claude Managed Agents sandboxes still use `v1alpha1`. Can the migration wait until next quarter?**

It shouldn't wait. From 1.36.3-gke.1767000 up to, but not including, 1.37.2-gke.1325000, GKE serves both the `v1alpha1` and `v1beta1` Agent Sandbox APIs, yet sandboxes that haven't moved can break on those versions. Hold automatic upgrades and move to `v1beta1` immediately.

The hold is a GKE maintenance exclusion, and the type depends on where you are in that range:

- A 1.36 patch from 1.36.3-gke.1767000, which is your case: `no_minor_upgrades`.
- 1.37: `no_upgrades`, whose length GKE limits.

Finish the move before the exclusion ends.